A data analyst is trying to work out why a Claude Code run produced the wrong spreadsheet. He opens the run's trace and finds timings for every step, but the prompt reads `<REDACTED>` and the tool steps don't show what went in or came out.

This is the default behavior of Claude Code's beta tracing. Spans, the records that make up a trace, redact user prompt text, tool input details, and tool content unless he opts in. Three variables include that data:

```bash
export OTEL_LOG_USER_PROMPTS=1   # user prompt text
export OTEL_LOG_TOOL_DETAILS=1   # tool input details
export OTEL_LOG_TOOL_CONTENT=1   # tool content
```

They work on top of the tracing setup itself: `CLAUDE_CODE_ENABLE_TELEMETRY=1`, `CLAUDE_CODE_ENHANCED_TELEMETRY_BETA=1`, and a destination in `OTEL_TRACES_EXPORTER`. With them set, the exported spans carry that text.